**Custom-role permissions for Claude Science remote compute**

Custom roles in an Enterprise organization control who can use Claude Science on a server, lab machine, or cluster. The permissions differ by connection type:

* **Remote control**: **Claude Code**, **Claude Code cloud sessions**, **Claude Code remote control**, and **Computer access**.
* **SSH**: **Claude Code** and **Computer access** for **Add compute**, plus **Local code execution** for running Claude Science code. **Connect to SSH hosts** is also required if the organization had the standalone Claude Science app turned on.